**Mounted directory is empty after I tidied up my paths**

*While moving self-hosted Claude Managed Agents from 0.15.0 to a newer release on Docker Compose, I renamed `cma-onprem` to `cma-server` on both sides of my mount line. The container now sees nothing in that folder. Did the upgrade wipe it?*

The likelier cause is your edit to the left side. A `volumes:` line has the host path before the first colon and the container path after it. An upgrade from 0.15.0 or earlier requires renaming only the container path: `/etc/cma-onprem/` becomes `/etc/cma-server/`, and `/run/cma-onprem/` becomes `/run/cma-server/`. When you rename the host path too, Docker mounts an empty directory. Restore the original name before the first colon and keep the new name after it.